Gaps keep appearing in a chart that an energy utility's developer builds from paged results of Claude Platform's Compliance API. The cause is in the loop: when a call returns 429 Too Many Requests, the code pauses for a fixed second and moves its cursor (the saved position in the paged results) onward, skipping a page it never received. A 429 is retryable, with two rules. Wait the number of seconds given in the `retry-after` response header, and retry without advancing the cursor. In Python, where `fetch_page` is the developer's own function returning a `requests` response:

```python
import time

response = fetch_page(cursor)
while response.status_code == 429:
    time.sleep(float(response.headers["retry-after"]))
    response = fetch_page(cursor)  # same cursor
```

The cursor moves only after the page has arrived.